During code review, Noor finds that her team's Model Context Protocol (MCP) client fetches whatever image address a connected server supplies and drops the result straight into the interface, vector files included.

That falls short of two rules in MCP proposal SEP-973 (created 2025-07-15, status Final), which introduced the optional `icons` field. Consumers of icons MUST take steps to ensure that URLs serving icons come from the same domain as the client/server or from a trusted domain. Consumers MUST also take appropriate precautions when consuming SVGs, because SVG files can contain executable JavaScript. Noor asks for a check of each icon's `src` URL against the server's own domain and the domains the team trusts, and for `image/svg+xml` icons to be handled as content that may carry script. She also consults the current MCP specification, which holds the authoritative requirements.